**Comparison: `CLAUDE_CODE_AUTO_MODE_SERVER=0` in general and on self-hosted runners**

Some settings turn off the server-side safety checks of auto mode. One example is:

```
CLAUDE_CODE_AUTO_MODE_SERVER=0
```

Anthropic announced on December 18, 2026 that auto mode will require server-side checks starting February 16, 2027, and that client-side checks will stop working then. The announcement gave a general rule for these settings and a separate instruction for self-hosted runners, meaning runners that a user or team hosts itself.

| | General rule | Self-hosted runners |
|---|---|---|
| Version needed to keep auto mode | Claude Code 2.1.345 or later; Claude Desktop 19.9903.1 or later | Claude Code 2.1.345 or later |
| Settings that turn off server-side checks | No longer apply in Claude Code 2.1.345 or later from February 16, 2027 | Still need to be removed |

The general rule has two conditions, a date and a version. From February 16, 2027, and in Claude Code 2.1.345 or later, settings of this kind stop applying. It covers `CLAUDE_CODE_AUTO_MODE_SERVER=0` and other settings that turn off server-side checks.

Updating Claude Code is only half of the work on a self-hosted runner. Anthropic also told operators to remove `CLAUDE_CODE_AUTO_MODE_SERVER=0`, and gave the reason: so that actions aren't blocked. The Claude Code minimum is the same in both columns, which leaves the removal step as the difference. Anthropic's runner guide is the reference for runner setups.